**The api.pagespool.com connection**

A user who wants to know which host Pagespool's SEO plugin for Claude reaches can find it on the Claude marketplace listing: api.pagespool.com. That address is given as the connection target of one item that comes with the Website SEO Audit plugin. The item in question is named "Pagespool for SiteOne Crawler".